**Since `erpInvoices` embeds suggested transactions in TRES, I can request the same field on `erpBills`, right?**

No. As the tres-invoice-bill-matching skill in the TRES Finance plugin describes the TRES GraphQL schema, only invoices carry it. An `erpInvoices` result can include this selection, which the skill uses as the ranked list for invoices:

```graphql
suggestedSubTransactionMatches {
  id score confidenceTier
  subTransaction {
    id amount fiatValue
    asset { symbol identifier }
    tx { identifier timestamp platform }
  }
}
```

`erpBills` does not expose `suggestedSubTransactionMatches`. For a bill, Claude is told to fetch just the metadata (`id billNumber vendorName vendorId origAmount balance dateCreated dueDate billingStatus integration { integratedApp companyName }`) and go straight to the fallback search of ledger transactions.